**`vaults().credentials().update` in the Anthropic Java SDK**

`client.beta().vaults().credentials().update(...)` rotates a credential held in a Claude Managed Agents vault, the store for MCP server credentials. A typical moment to call this beta method is after a token refresh. Its positional argument is the credential ID, while the vault ID is set inside `CredentialUpdateParams` through `.vaultId(...)`. The `create` method differs, since it takes the vault ID positionally.

```java
client.beta().vaults().credentials().update(credential.id(),
    CredentialUpdateParams.builder()
        .vaultId(vault.id())
        .auth(newAuth) // a BetaManagedAgentsMcpOAuthUpdateParams
        .build());
```